Two stoppages on a dashboard both show unconfirmed causes. A maintenance dispatcher has to work out whether a technician still owes an answer on each, or whether one came from a demo where nobody was ever sent.

The required `technician_step` enum in the claude-for-manufacturing plugin's downtime record (anthropics/claude-plugins-official) separates those cases. It describes the pause for the technician in Chain 4, the chain from `breakdown-diagnosis` to `daily-production-report`. `confirmed` means the technician came back and confirmed or corrected the cause. `pending` means the chain paused and is waiting. `skipped` means no technician step happened: a test, a demo, or a record folded in straight away. Where `diagnosis_state` labels a diagnosis as advice, `technician_step` says why it is still advice, and the report and the dashboard say which case applies. A record with the technician not yet finished reads:

```yaml
diagnosis_state: advisory
technician_step: pending
```